**Q: I see `claude_survey_responses_exported` in our Compliance API feed. I assumed that export was just totals per question, with no names. Right?**

No, it is response-level data. That activity in `GET /v1/compliance/activities` means an organization admin downloaded an in-app survey's responses as a CSV file with one row per response. Each row holds:

- the member's email address
- the groups, department and cost center they were invited through
- the product they answered in
- the submission time
- their answers

The email cell is blank when the address is no longer available, for example because the member left the organization. The activity itself identifies the survey with `survey_id` and gives the number of exported responses in `response_count`.